Dev's company already uses one script to fetch inference tokens and another to produce telemetry headers for its desktop users. Now the engineering team works in the terminal, and Dev wonders whether he must build a second setup for them.

If the organization manages Claude Code in the terminal from the Enterprise Admin Console, Claude Code can run the same two scripts: the **Helper script** set on the **Connection** page and the **OTLP headers helper script** set on the **Telemetry & updates** page.

Claude Code checks each script before it runs it. On macOS and Linux, the developer's account must not be able to change the script, its interpreter, files named in arguments, or the folders above them. On Windows, the script and those files belong under `C:\Program Files`. A developer can run `/status` in Claude Code to see why a script didn't run.